A digital archivist at a community library suspects that most donated files arrive without a usable summary, and she wants to know how bad the problem gets on a commercial platform before she raises it with her board.

Scribd, Inc. measured it on its own products. The company found that approximately 70% of user-uploaded content on Scribd and Slideshare had low-quality or missing metadata. Metadata is the descriptive information attached to a document, and the gap was primarily in descriptions. The consequence was that users had difficulty discovering relevant material among hundreds of millions of documents. Scribd, Inc. responded by using Claude to create the metadata automatically, and Anthropic's case study reports that this helped address the 70% of uploads that lacked quality metadata. The figure is approximate and comes from Scribd, Inc.'s own finding.